The Claude Code Analytics API is not a real-time feed. Its metrics become available with a delay of up to 1 hour, and the delay is there for consistency. A dashboard built on `/v1/organizations/usage_report/claude_code`, the Admin API endpoint for daily aggregated Claude Code usage, can therefore lag behind the sessions and commits that developers have just made.